**`MCP_TIMEOUT` (Claude Agent SDK)**

`MCP_TIMEOUT` is an environment variable that raises the connection time limit for MCP (Model Context Protocol) servers in the Claude Agent SDK. Its value is in milliseconds. By default, connections to stdio, HTTP and SSE servers passed in `options.mcpServers` time out after 30 seconds. This setting gives a slow server 60 seconds to start:

```bash
export MCP_TIMEOUT=60000
```